Three helper agents are searching the web at the same time, and Ingrid's log shows their searches jumbled together. As the developer on the project, she needs to attach each search to the helper that made it.

The `parent_tool_use_id` field solves this in the Multi-Agent Research System, the Python `research-agent` demo in the `anthropics/claude-agent-sdk-demos` repository. The field links a tool call to its subagent, the helper agent that issued it. When the Lead Agent spawns a Researcher through the `Task` tool, it gets an ID such as "task_123". All tool calls from that Researcher then include:

```python
parent_tool_use_id = "task_123"
```

The demo's hooks, functions that intercept every tool call before and after execution, use this ID to identify which subagent made the call. Ingrid can group her searches by the same value.